**Q: I pay for Claude Pro, and I read that Anthropic's DPA gets accepted automatically along with the terms. Since I'm a paying customer, that explanation is about me too, isn't it?**

Paying for Claude Pro doesn't put you in the group that explanation describes. Anthropic's guidance on viewing and accepting the Data Processing Addendum (DPA) applies to its commercial products, for example Claude for Work and the Claude API. For those, the DPA is automatically incorporated into Anthropic's Commercial Terms of Service, and accepting those terms also accepts the DPA.

Claude Pro is one of Anthropic's consumer products, as is Claude Free. Anthropic addresses consumer products separately, so the consumer guidance is the place to look for your plan.